**Limiting Claude Code instructions to certain files**

Some instructions matter for only one part of a codebase, such as input validation requirements for API endpoints written in TypeScript. Claude Code can hold those instructions back until Claude works on a matching file, which reduces noise and saves context space. To get this behavior, put the instructions in a markdown file under `.claude/rules/` and open the file with YAML frontmatter that names the target files as glob patterns:

```markdown
---
paths:
  - "src/api/**/*.ts"
---
```

The field that does the scoping is `paths`, and the result is a path-scoped rule.